**Q: What kind of object comes back when I GET a federation issuer? I'm writing a type for it and want to name it sensibly.**

The Claude API's Get Federation Issuer endpoint, `GET /v1/organizations/federation_issuers/{federation_issuer_id}`, responds with a `FederationIssuer` object. That object stands for one registered external OIDC identity provider, so `FederationIssuer` is the natural name for your type. In the example 200 response, its `type` field holds `"federation_issuer"` and its `id` is `fdis_01SDCCSbTxrXDpWc1phhtcfK`.

To receive the object, your request has to use an OAuth access token with the `org:admin` scope, as Admin API keys are refused on this endpoint.